A developer who wants Claude to finish a long response in a later request, instead of starting over, needs a beta feature of the Messages API. Experimental features and new model capabilities are reached through beta headers until they join the standard API. For spreading one assistant turn over several requests with a resumption token, the feature is called Resumable Messages, and its required header line is this:

```
anthropic-beta: resumption-2026-10-08
```